A report may claim more than its data shows, ignore other explanations, leave uncertainty unstated, recommend actions that do not follow from its findings, or sound more confident than its evidence allows. Catching those five faults in the written story of an analysis is the purpose of the "Evaluate Narrative and Conclusions" step, which Claude carries out as part of the validate-data skill in Anthropic's Data Analyst plugin.